**Design note: a connector demand dashboard across linked Claude Enterprise organizations**

*Goal.* Show a parent organization which connectors members of each child organization have asked for in claude.ai's connector directory. The data comes from `GET /v1/organizations/connector_requests` in the Claude API, which returns one Connector Request per requested connector. The Connectors API is in beta, serves Claude Enterprise only, and excludes Claude Platform (Claude Console) organizations and those with HIPAA readiness enabled.

*Access.* The dashboard uses a `read:org_audit` key created for all of the parent's linked organizations and passes each child's UUID or `org_`-prefixed ID as `organization_id`. A `read:compliance_org_data` key created the same way could do this too, while the Compliance API is enabled. Other keys may name only their own organization, and a key with no organization of its own must always send the parameter.

*Views.* Three array filters, which combine, map to controls: `status[]` (`approved`, `denied`, `pending`, or omitted for all), `actor_ids[]` for members by `user_` ID, and `directory_connector_ids[]` for connectors by `mcpd_` ID. The interface caps each ID list at the API's limit of 100.

*Columns.* Rows show `directory_connector.name`, `status`, `blocked`, `created_at`, `latest_requested_at`, `resolved_at` and `resolved_by.name`. The store also keeps `connector_id`, `resolution_id`, the rest of `resolved_by` (`type`, `user_id`, `email_address`) and the rest of `directory_connector` (`id`, `description`, `url`, `directory_url`, `type`).

*Consistency.* Each page reapplies the filters. An item decided during a `status[]=pending` sweep leaves later pages, and one requested again mid-sweep may repeat or be skipped. Rows are therefore keyed by organization and `directory_connector.id`.

*Errors.* Besides the general HTTP errors, the client reads `error.details.error_code` on a 400 and surfaces `too_many_connector_requests` when it appears.